For standalone terminal use and scripted or CI setups, the QuickDesign README recommends installing through npm rather than through the Claude Code plugin marketplace. Running `npm install -g @quickdesign/cli` and then `quickdesign init` once leaves the `quickdesign` binary installed and the Claude Code skill in `~/.claude/skills/quickdesign/`. Someone who wants a single run with no global install can use:

```bash
npx -y @quickdesign/cli init
```

Whichever of the two install routes is chosen, @quickdesign/cli needs Node.js ≥ 18.17.